# `is systemd --user`, from `kill` or `pkill` in Claude Code

A message containing `is systemd --user` can come back from a `kill` or `pkill` command in Claude Code. The fix is to ask Claude to use the process ID of the process that you want to stop. This applies across the Claude Code CLI, the Desktop app and cloud sessions, which wrap the same CLI.